**Q: My assumption is that AI-written code just means more pull requests to get through, and ordinary review handles it fine. Does the cubic case study agree?**

It doesn't. Anthropic's case study on cubic, an AI-powered code review platform that uses Claude, said that traditional code review processes were designed for human-written code and couldn't handle AI's rapid output. It also named a second problem that it called even more concerning: developers began trusting AI-generated code without proper review, assuming it was correct. According to the case study, the speed that made AI coding attractive was creating quality and oversight problems, and existing tools couldn't address them.